A developer's market-research agent currently pauses when its history gets large, makes an extra call asking Claude for a recap, rebuilds the message list, and resends the original question. She wants to replace those steps but needs to know what would happen in their place.

Threshold compaction, in beta with the header `compact-2026-01-12`, runs that sequence on the server inside an ordinary Messages API request. After she adds the `compact_20260112` strategy to `context_management.edits`, the API does four things:

1. It detects that input tokens have reached the trigger threshold, 150,000 by default.
2. It generates a summary of the current conversation.
3. It creates a `compaction` block, a content block holding that summary.
4. It continues the response using the compacted context.

Her client's remaining job is to append the response to its messages for the next request.